**System hoisting and tool removal: two middleware shortcuts**

System hoisting means moving a `role: "system"` message out of the conversation and into the top-level `system` field of a Claude API request. It invalidates every `thinking` block in the conversation. Tool removal means deleting `tools` in order to switch tool use off, which also breaks preserved thinking, the check that history before a replayed block is unchanged. Leave the system message where the caller placed it, keep `tools` in the request, and disable tool use with:

```json
"tool_choice": {"type": "none"}
```